A sports analyst keeps match-report experiments with Claude in interactive notebooks. Opened in a text editor, each one is a tangle of brackets and quotation marks, and the analyst worries that upgrading the `anthropic` Python SDK from 0.x to 1.x will corrupt them.

A Jupyter `.ipynb` file is JSON, and each cell's code is stored in source strings. Text searches for upgrade signals therefore match inside those cell sources:

```bash
rg -n -F "%pip install" notebooks/
rg -n -F "top_k" notebooks/
```

The edits belong in the source strings themselves. That includes `%pip install` lines, which may still ask for a 0.x release; a range for 1.x is written `anthropic>=1,<2`. After every change the file has to remain valid JSON. This applies to notebooks inside the scope agreed for the upgrade.